# Four Backoff Formulas for a Zoom Meeting SDK Bot, Compared

Backoff is the delay a bot waits before trying to reconnect. The Zoom plugin's Meeting SDK Bot (Linux) guide uses plain exponential backoff in its example `MeetingBot` class and offers three substitutes. The table assumes `config.reconnect_base_delay_ms` is 2000, which matches the guide's 2s, 4s, 8s illustration.

| Strategy | Rule | Attempts 1 to 5 |
|---|---|---|
| Exponential (used in the example) | The base delay doubles each attempt | 2s, 4s, 8s, 16s, 32s |
| Linear | Base delay times attempt number | 2s, 4s, 6s, 8s, 10s |
| Capped exponential | Doubling, limited to 30000 ms | 2s, 4s, 8s, 16s, 30s |
| Jittered | Doubling plus a random offset | The exponential value plus `rand() % 1000` ms |

```cpp
// Exponential
int delay_ms = config.reconnect_base_delay_ms 
               * (1 << (reconnectionAttempt - 1));

// Linear
int delay_ms = config.reconnect_base_delay_ms * reconnectionAttempt;

// Capped exponential
int delay_ms = std::min(
    config.reconnect_base_delay_ms * (1 << (reconnectionAttempt - 1)),
    30000  // Cap at 30s
);

// Jittered
int base_delay = config.reconnect_base_delay_ms * (1 << (reconnectionAttempt - 1));
int jitter = rand() % 1000;
int delay_ms = base_delay + jitter;
```

The guide gives the jittered form a stated purpose: avoiding a thundering herd, the situation in which many clients retry at the same moment.

Each formula yields `delay_ms`. In the example, a detached `std::thread` sleeps for that many milliseconds and then calls `attemptRejoin()`.

The number of retries is controlled separately from the delay. The function `handleDisconnection` increments `reconnectionAttempt` and compares it with `config.reconnect_max_attempts` before computing any delay. Once the counter reaches that maximum, the bot calls `cleanup()`, reports `notifyFailure("Max reconnection attempts exceeded")` and returns, so the later delays in the table occur only if the configured maximum is high enough.